**Q: My team writes C++ all day. Am I right that we can stay in C++ for a Linux desktop app on a Zoom SDK whether we choose Qt or GTK?**

Yes, both routes are C++. The Qt vs GTK comparison in the Zoom plugin's "SDK Wrappers and GUI Integration" guide, in Anthropic's knowledge-work-plugins repository, lists the language for Qt as "C++ (native)" and for GTK as "C++ (GTKmm wrapper)". The difference is how your code reaches the toolkit. Qt is used directly from native C++, while GTK is reached through GTKmm, a wrapper that exposes it to C++. That is why the guide's GTK example uses classes such as `Gtk::Window` and `Gtk::Box` and installs `libgtkmm-3.0-dev`.